Suppose an organization runs two applications on Claude Platform and wants Zero Data Retention with customer-owned storage for just one of them. Picking different models inside a shared workspace won't achieve the split, since the setting can't be on for some models and off for others there. The solution is two workspaces, selected through the API key or the workspace ID, with Enterprise Frontier Safeguards (EFS, in beta) enabled in only one.